A developer at a small logistics firm keeps a spreadsheet with a row for every change she makes to her support agent's instructions, and she numbers the rows by hand so she can say which revision is which.

Claude Managed Agents does that numbering for her. An agent there is a stored definition with a model, a system prompt and tools. Each call to `client.beta.agents.update(...)` in the Python SDK produces a new version of the agent, and the object it returns holds that new version in its `version` attribute.

```python
from anthropic import Anthropic

client = Anthropic()

updated = client.beta.agents.update(
    agent.id,
    version=agent.version,
    system="You answer questions about parcel deliveries.",
)
print(f"updated to version {updated.version}")
```

Here `agent` is the object she got when creating or retrieving the agent. The `version` she passes in is the current one she is updating from, and `updated.version` is the one just produced.